A doctoral student in marine biology is starting a new chapter and wants Claude's help with the scholarly groundwork: finding papers, making sure her bibliography holds up, and learning which groups lead the field. She would like Claude to draw on an actual index of research for all of this.

The OpenAlex plugin, listed in the Claude marketplace, is built for that. It lets Claude search OpenAlex, which the plugin's listing describes as "the free and open index of the world's scholarly research." The plugin comes with skills that teach Claude three jobs: finding literature on a topic, checking reference lists, and mapping who works on a field. Each of her needs matches one of those jobs. To get it, she uses the "Add to Claude" link on the OpenAlex marketplace page.